**Why a slow webhook breaks a Zoom RTMS stream**

Zoom RTMS delivers meeting media, such as audio, video and transcripts, to an app over WebSocket connections. The app learns about a stream through a webhook, an HTTP request from Zoom to the app's server, and then connects. The troubleshooting guide in the RTMS skill of the Zoom Plugin, a partner-built Claude plugin in the GitHub repository anthropics/knowledge-work-plugins, traces random disconnections and duplicate connections to how quickly that webhook is answered.

Two rules combine to cause the problem. Only 1 connection is allowed per stream, and Zoom retries a webhook when the handler takes too long to respond. The retry produces a second connection, and the second connection kicks out the first.

The first defense is to send the 200 response before doing any work and to process the event asynchronously afterward:

```javascript
app.post('/webhook', (req, res) => {
  res.status(200).send();

  setImmediate(() => {
    handleRTMSEvent(req.body);
  });
});
```

A handler that runs `await heavyProcessing(req.body)` and only then sends 200 is wrong, because Zoom retries while it waits.

The second defense is to remember which streams are already connected. A `Map` keyed by `payload.rtms_stream_id` lets the app ignore a started event for a known stream and forget the stream once it stops:

```javascript
const activeSessions = new Map();

function handleRTMSStarted(payload) {
  const streamId = payload.rtms_stream_id;
  if (activeSessions.has(streamId)) {
    console.log('Already connected, ignoring duplicate');
    return;
  }
  activeSessions.set(streamId, Date.now());
  connectToRTMS(payload);
}

function handleRTMSStopped(payload) {
  activeSessions.delete(payload.rtms_stream_id);
}
```